**Q: I was about to switch the Claude Code iMessage plugin to pairing mode, but wouldn't that auto-reply with a code to everybody who texts me, family included?**

Your worry is correct. Under the `pairing` policy, every contact who texts the Mac receives a pairing code in reply, and their message is dropped. For that reason the plugin's ACCESS.md advises using `pairing` only if very few people have the number.

If you do enable it, you handle each pending code yourself, approving it with `/imessage:access pair <code>` or discarding it with `/imessage:access deny <code>`:

```
/imessage:access pair a4f91c
/imessage:access deny a4f91c
```